**The recipe card Claude designed for me looks a bit bland. Is that just what it produces?**

Claude can opt for generic output by default, but you can guide it toward a more unique design. Three techniques help:

- Reference the standard you are aiming for: "make this look like work from a top design agency."
- Frame the task through an expert perspective: "approach this as an experienced designer would."
- Ask Claude to grade its own output against quality criteria.

Reaching your preferred design can take iteration. When a version feels basic, pinpoint what is missing and ask Claude for targeted improvements to those parts of the card.